# Worked example: which turn gets the new effort level

With per-message effort, a Claude API beta, an empty `system` message sets a new effort level for later turns. Its position decides where the level begins. The Python code below targets Claude Opus 5.6, with `high` at the top level and a drop to `low`. The list `earlier` holds the turns already sent and ends with an `assistant` reply.

```python
low = {"role": "system", "content": [], "output_config": {"effort": "low"}}
ask = {"role": "user", "content": "Summarize the plan in one sentence."}

response = client.beta.messages.create(
    model="claude-opus-5-6",
    max_tokens=4096,
    output_config={"effort": "high"},
    messages=earlier + [low, ask],
    betas=["mid-conversation-output-config-2026-07-01"],
)
```

**Case 1: `earlier + [low, ask]`.** The system message follows an `assistant` turn, so the level waits for the next `user` turn with new input. That turn is `ask`, and the summary is written at `low`.

**Case 2: `earlier + [ask, low]`.** Now the system message comes directly after a `user` turn with new input. Claude's reply to that same turn uses `low`.

**Case 3: a tool loop.** Suppose the system message follows a `user` turn that contains nothing but `tool_result` blocks. Such a turn is not new input, so the next reply stays at the prior level. The `low` level starts only when a later `user` turn brings new input.

In all three cases, `low` remains in force once it starts. It applies to the following turns until another message changes the level, so returning to `high` this way means adding a second effort message.

One more condition applies when the effort message is adjacent to a `system` message that has content. Both messages must then obey the placement rules for mid-conversation system messages.